**How does the Word (By Anthropic) extension actually drive Word? Can it start touching my documents as soon as I add it?**

It can't reach Word until you allow it. The Word (By Anthropic) extension, listed in the Claude plugin marketplace, controls Microsoft Word through AppleScript automation on macOS. Before it accesses Word, it requires your explicit permission, which you give through macOS security prompts. Adding the extension to Claude is therefore a separate step from granting access: Claude can create, edit or format Word documents through AppleScript only after you have approved those prompts.